For fixes to serve the whole population of inputs to a Claude API application, the analyzer in a hillclimb (the step that reviews train cases and suggests changes each round) needs to see more than pathological examples. A train slice assembled from the worst cases denies it that view and pulls its changes toward the tail. Nothing stops the analyzer from concentrating on failures, so long as they are failures found inside a randomly drawn train split.